**`POST /sessions/{session_id}/messages`**

This route of the FastAPI server in the "Hosting your agent" cookbook delivers a prompt to the Python Claude Agent SDK research agent. The caller picks the session ID in the path, such as `demo-1`, and sends a JSON body with a `prompt` field. The reply is a `text/event-stream` of SDK messages. There is no auth on the server: it validates the `session_id` format and trusts the caller, since authentication belongs to the gateway.

```bash
curl -N -s -X POST http://localhost:8000/sessions/demo-1/messages \
-H 'Content-Type: application/json' \
-d '{"prompt":"What are the three most interesting AI agent trends right now?"}'
```